**Building the approval URL in Python**

An approval URL for Linked billing (beta, Claude Platform OAuth) is built from your client ID and a `request_uri`:

```python
f"https://auth.claude.com/oauth/authorize?{urlencode(query)}"
```

`query` holds `client_id` and `request_uri`. The latter is read with `response.json()["request_uri"]` once `response.is_success` has been checked. The response comes from a plain HTTP call, because `auth.claude.com` has no SDK coverage:

```python
response = httpx2.post("https://auth.claude.com/v1/oauth/par", json={...}, timeout=10)
```

That call is the pushed authorization request, with its fields in `json`, and installing the Anthropic SDK brings `httpx2` along.